Kenji builds an internal assistant with Claude on Amazon Bedrock. Whenever it needs an order status, he looks the status up and pastes it into the prompt by hand. He wants Claude to work with functions in his code instead.

He should take the "Tool use" module of Claude Academy's "Claude with Amazon Bedrock" course. After an introductory lesson, it goes through tool functions, JSON Schema for tools, handling tool use responses, running tool functions and sending tool results. Later lessons extend this to multi-turn conversations with tools, adding multiple tools and batch tool use, which become relevant once his assistant has more than one function. The remaining lessons are "Structured data with tools", "Flexible tool extraction" and "The text editor tool", followed by a quiz on tool use.